Measuring a company's debt load starts by adding the current portion of debt to long-term debt to get Total Debt, then subtracting cash to get Net Debt. Each can be divided by EBITDA. Interest Coverage is EBITDA over interest expense, while net interest expense as a percentage of debt uses long-term debt as its denominator. Debt / Total Cap divides Total Debt by Total Debt plus Total Equity, and Debt / Equity divides it by Total Equity alone. Anthropic lists these as credit metrics in the formula reference of the 3-statement-model skill in anthropics/financial-services.